Viktor's agent reviews engineering drawings on a very high-resolution monitor. Full captures get rejected, and after he shrinks them, close-ups cropped from the shrunken picture are too blurry to read.

Both symptoms come down to image handling in his driver for the beta computer toolset (`computer_toolset_20260801`) in the Anthropic TypeScript SDK. The SDK never resizes an image that a driver returns, and the API rejects an image that exceeds the model's image limits. His `BetaAbstractComputerToolset20260801` subclass therefore has to scale the capture itself before `screenshot` returns it.

The `zoom` tool needs a different source of pixels. Viktor should capture the requested region at display resolution instead of cutting it from the scaled screenshot, so the small labels keep their detail. That image is not resized by the SDK either, so the same limits apply to it.